# Answering a Claude Code tool call with an MCP task

A Model Context Protocol (MCP) server can reply to a long-running `tools/call` from Claude Code with a *task*, a handle for work that finishes later. The MCP tasks extension, `io.modelcontextprotocol/tasks`, defines the messages.

The client decides whether a task is allowed. On a protocol revision 2026-07-28 connection, each request lists Claude Code's capabilities at `params._meta["io.modelcontextprotocol/clientCapabilities"]`, and the extension appears under `extensions`. A server that returns a task to a request lacking the extension causes the tool error `Unsupported result type 'task' for tools/call`. An answer missing `taskId` or a valid `status` fails with that error as well.

The task object is the JSON-RPC `result` of the response, and a `content` array is unnecessary:

```json
{
  "resultType": "task",
  "taskId": "build-7f3a9c2e",
  "status": "working",
  "statusMessage": "Compiling, 40 of 212 files done",
  "createdAt": "2026-10-22T14:03:07Z",
  "lastUpdatedAt": "2026-10-22T14:03:07Z",
  "ttlMs": null,
  "pollIntervalMs": 10000
}
```

`resultType: "task"` is the marker; a reply without it is read as a plain tool result. `status` is required and takes one of five values: `working`, `input_required`, `completed`, `failed` or `cancelled`. Anything else in this first answer produces the `Unsupported result type` error. While the status stays `working`, Claude Code continues to poll.

The extension also requires `createdAt`, `lastUpdatedAt` and `ttlMs`, where `ttlMs` can be `null`. An elapsed `ttlMs` does not make Claude Code drop the task. `statusMessage` and `pollIntervalMs` are optional.

Timing matters for HTTP servers and claude.ai connector servers: the task answer must begin within the per-request timer. Such a server accepts the job, sends the task object, and only then starts the work.